An engineer moving both Messages API code and a Claude Managed Agents agent to Claude Fable 5.2 or Claude Mythos 5.2 treats speed differently in each. In the agent's `model` object, this setting has to be deleted if present:

```text
speed: "fast"
```

Neither workload can rely on Priority Tier, which supports neither model. The Messages API requests, however, can use fast mode, provided that the platform is one where it's available for the chosen model.